**Q: An export from the Claude Office add-in is only chat transcripts, so I can drop it in our team's shared folder, can't I?**

It holds more than transcripts. An export of Claude Office add-in data contains sign-in credentials and connector tokens as well as conversation text. For that reason the README of Anthropic's claude-for-msft-365-install plugin says to "treat the output folder as a secret." The export scripts are read only toward Office and write only to the folder you name, so the warning concerns that destination folder. The macOS export command shown in the README sets `umask 077` and writes under the home directory:

```bash
(umask 077; ./scripts/export-addin-data.sh --out ~/claude-export)
```